**The two forms of Claude Tag's `!fork` command**

In Claude Tag (Claude in Slack), `!fork` continues a thread's conversation in a new thread, and it comes in two forms:

```text
@Claude !fork <prompt>
@Claude !fork #channel <prompt>
```

The first form omits the channel, so the new thread starts in the same channel as the original. The second form names a channel, and the conversation continues there. A named channel must be public, with both the user and Claude as members. Either form is sent from inside a public-channel thread that Claude is part of, and both need a prompt.